By default, retrieving a Managed Agents agent on Amazon Bedrock gives you its latest version, with nothing extra added to the request. Fetching one particular version takes an int32 number in the query string, and the lowest allowed value is 1, so 0 or a negative number does not qualify. On the beta Get Agent (Amazon Bedrock) endpoint of the Claude API, `GET /anthropic/v1/agents/{agent_id}`, this optional query parameter is named `version`.